**Do the Claude 5.5 models share a single retirement date?**

*We route between Opus, Sonnet and Haiku 5.5 on the Claude API, plus Fable 5.1 and Mythos 5.1. I assumed one date covers the whole 5.5 set.*

Each 5.5 model has its own tentative date. `claude-opus-5-5` retires not sooner than September 22, 2027, `claude-sonnet-5-5` not sooner than September 28, 2027, and `claude-haiku-5-5` not sooner than October 7, 2027. The pair that does share a date is `claude-fable-5-1` and `claude-mythos-5-1`, both not sooner than September 1, 2027, the earliest in your mix. All five are Active, meaning fully supported and recommended, and none has a deprecation date. These dates hold on Anthropic-operated platforms; partner-operated ones such as Amazon Bedrock set their own.